**The effort parameter with Claude adaptive thinking**

The effort parameter guides how much Claude thinks when it is combined with adaptive thinking, the mode used by current models such as Claude Opus 5 and Claude Sonnet 5 in which Claude decides how much reasoning each request needs. The effort level acts as soft guidance for Claude's thinking allocation. It takes the place of the manual token budget (`budget_tokens`) that a developer would otherwise manage on models without adaptive thinking.